**Q: On Page SEO Checker gives me more ideas than I can act on. How does the Semrush Skills plugin decide what goes first?**

The Semrush Skills - Automations.app plugin in the Claude marketplace handles this with its `semrush-on-page-opportunities` skill, which prioritizes ideas from the Semrush On Page SEO Checker. Its listing names four criteria for the ordering: intent, user utility, competitor evidence, and first-party performance. Evidence about competitors is therefore one input among four, weighed along with the intent involved, how useful a change would be to users, and first-party performance. Content optimization is among the SEO workflow areas that the plugin's overall description says it helps plan.